**Which hook to use for structured output after Claude Code 2.1.354**

To block or read structured output, the Claude Code changelog for 2.1.354 points users to a `PreToolUse` hook on `StructuredOutput`. The advice accompanies a revert. Version 2.1.353 had let another hook type block structured output and see it in `last_assistant_message`, and 2.1.354 took that back. The hook type affected was `SubagentStop`.